**"Switch to a CA that setup added": when to look at it**

"Switch to a CA that setup added" is the procedure to check after setup passes on a Claude Enterprise MCP tunnel without having interrupted anything. At that point you determine whether the tunnel should move to the certificate authority (CA) that setup added. If setup did interrupt an install or some other procedure, the next task is different: go back to that work and complete it.